An online-store back-office bot has access to a large hosted set of inventory, shipping and pricing actions. Its developer wants rarely used ones kept available without sending their descriptions up front, and one action switched off.

The MCP connector (beta) connects the Messages API to remote Model Context Protocol servers, and its `mcp_toolset` entry gives each tool two booleans. `enabled` defaults to `true` and decides whether the tool is on. `defer_loading` defaults to `false`; when it is `true`, the tool's description is not initially sent to the model. Deferred loading is used together with the tool search tool, which searches across large tool sets. Both fields are valid in `default_config` (the whole set) and in `configs` (one tool).

```json
{
  "type": "mcp_toolset",
  "mcp_server_name": "store-mcp",
  "configs": {
    "export_catalog": {"defer_loading": true},
    "reset_prices": {"enabled": false}
  }
}
```